A health check in a Ruby translation service for subtitles asserts that the client has a token. Following an upgrade the check fails, although requests to the Claude API still go out, and a new line shows up on standard error at startup.

The machine has both `ANTHROPIC_API_KEY` and `ANTHROPIC_AUTH_TOKEN` set, and the code calls `Anthropic::Client.new` without a credential argument. In the Anthropic Ruby SDK release for API version `2026-10-21`, the key is used in that case and `client.auth_token` is `nil`. The SDK also warns through `Kernel#warn`, once for each process:

```text
Anthropic: ANTHROPIC_API_KEY and ANTHROPIC_AUTH_TOKEN are both set. Using ANTHROPIC_API_KEY.
```

Unsetting the unused variable silences the warning. If the service should authenticate with the token, the developer unsets `ANTHROPIC_API_KEY`. If the key is correct, `ANTHROPIC_AUTH_TOKEN` goes and the health check stops looking at `client.auth_token`.